**How can I watch the schema migration of self-hosted Claude Managed Agents on Kubernetes? I want both its output and whether it has finished.**

The migration runs as a Job named after the server Deployment. Put the Deployment's name in `$server`, then use that same terminal for the other two commands:

```bash
server=$(kubectl -n cma-server get deployment -l anthropic.com/role=server -o jsonpath='{.items[*].metadata.name}')
kubectl -n cma-server logs job/$server-migrate
kubectl -n cma-server get job $server-migrate
```

The `logs` line prints the migration log, and the `get job` line reports the Job's status. Timing matters for the log, which can disappear after the Job stops retrying. Whether you're upgrading or rolling back, read it while `helm upgrade` is still waiting instead of leaving it until Helm has returned.